Storage for continuing a stopped Claude turn needs room to grow, which rules out any header or database column with a size cap. The value being stored expands along with the block that Claude left incomplete, and it also uses up part of the request size limit (the cloud platform's limit, for calls made through one). If the follow-up request would exceed that limit or the context window, no value is issued at all. This value is the resumption token of the Resumable Messages beta.